**A stable tool list when an MCP server is slow to connect in Claude Code**

Where tools load into the request prefix, new definitions appearing between turns invalidate Claude Code's prompt cache, so a slow MCP server could change the tool list after the first request. Claude Code can avoid this by sending the server's definitions from the transcript in that first request, provided the transcript recorded them. Once the connection completes with the same tools, nothing differs from what was already sent. This is how Claude Code treats a still-connecting server when you resume a conversation.